Unresolved ambiguities from a brand discovery run, such as two documents that conflict, are not meant to reach the user as dead ends. Each one comes with a recommendation from the agent, and the user is asked to accept it or replace it. This "confirm or override" presentation of open questions is what the Brand Voice plugin's `discover-brand` skill instructs Claude to use.